Two conditions must hold before Claude writes a full requirement-by-requirement comparison of a regulation and a company policy. The input has to be a final rule or a notice of proposed rulemaking (NPRM), and at least one of its requirements has to show a gap against the target policy. Pre-rule notices and comparisons that find no gaps get a single paragraph instead. This reservation of the detailed format is set by the `policy-diff` skill, which belongs to the regulatory-legal plugin in Anthropic's claude-for-legal repository.